Something seems off with prompt caching in a board-game rules helper, which sends Claude the same long rulebook with every question. Its C# developer has been dumping consecutive requests to disk and comparing them by eye. The Claude API C# SDK has a feature for examining cache behavior, called cache diagnostics, which takes a reference to a previous message.

It is non-beta, so the request stays on `client.Messages.*` with types from `Anthropic.Models.Messages`. The setting is the `Diagnostics` property, with `PreviousMessageID` inside it:

```csharp
Diagnostics = new() { PreviousMessageID = previousId },
```

In this snippet `previousId` is a variable in which the app kept the earlier message's id. Two more types are key to the feature in C#: `CacheControlEphemeral` and `ContentBlockParam`. The property name ends in a capitalized `ID`, so it is written `PreviousMessageID`.